**Before I connect: can the PocketSmith Complete Access connector actually change or delete things in my account?**

Yes. PocketSmith Complete Access, the Claude marketplace connector that gives Claude full access to your PocketSmith personal finance data, includes tools that modify it. Paired `create_` and `delete_` tools exist for accounts, attachments, categories, events, institutions and transactions, for example `create_transaction` and `delete_transaction`, or `create_account` and `delete_account`. Three more tools also make changes: `create_category_rule`, `assign_transaction_attachment` and `delete_forecast_cache`. If you don't want Claude ever to modify your data, PocketSmith offers a read-only version of the connector.